# How to turn on Bash sandboxing for one project in Claude Code

Bash sandboxing limits the write locations and network destinations available to Claude's shell commands. Setting it up has three parts: choose one of two sandbox modes, enable sandboxing for one project or across projects, and run two test commands as a check. These steps cover the one-project route, which uses the `/sandbox` command.

A project here means the folder you started Claude Code in, or the git repository that contains that folder.

1. Start Claude Code in the project, type `/sandbox`, and press Enter. The panel has three tabs: **Mode**, **Overrides** and **Config**.
2. On the **Mode** tab, press the down arrow to move into the list. It contains "Sandbox commands, with auto-allow", "Sandbox commands, with regular permissions" and "No sandbox". A check mark sits beside the option in use.
3. Move to the mode you want with the arrow keys and press Enter.
4. Read the confirmation line, for example:

   ```text
   ✓ Sandbox enabled with regular bash permissions
   ```

5. If you use auto mode, the permission mode in which a classifier reviews Claude's actions, restart Claude Code now. After that restart, Claude can list the websites and servers a command needs.
6. To verify, switch to the Manual permission mode in a project folder other than your home folder and ask Claude to run the two commands below. Approve each one if asked, and answer **No** to any unsandboxed retry. Both commands should fail.

   ```bash
   touch ~/sandbox-probe
   curl --noproxy '*' https://example.com
   ```

Claude Code records your chosen mode in the project's `.claude/settings.local.json` file.